A 3D-printing service has a `submit_print_job` function whose nested settings are easiest to convey through sample calls, so its definition carries a few. As the catalog grows, the developer wants to hold rarely used functions back until Claude asks for them, and plans to copy the samples into the system prompt in case they get dropped.

No copy is needed. On the Claude API, sample inputs attached to a definition are tool use examples, stored in the tool's `input_examples` field, and they work with the tool search tool. Add `defer_loading: true` to `submit_print_job` and leave `input_examples` in place. When Claude discovers the deferred tool through search, the API expands its `input_examples` along with its definition, so Claude receives the schema and the samples together.

The full definition still goes in the `tools` array on every request, because `defer_loading` controls what enters the context window, not what is sent.